Hassan, a data engineer, tries to continue a Claude Code session that was rewriting a pipeline in its own git worktree, a separate working directory with its own branch. The message he gets says `it cannot be resumed or re-entered`.

This wording means that, from the place where Hassan launched Claude Code, nothing in the session vouches for that worktree. The standard recovery is to recreate the worktree. Claude Code leaves the old directory and everything in it on disk, so he can recover his pipeline edits by hand first.

A second route exists when the worktree has a parent checkout, as Hassan's does: resuming the session from that parent checkout also works. He moves to the main project folder and resumes there.